**Ending a workspace's use of your bucket from the Console**

To stop one workspace from using your own Amazon S3 bucket without calling the Admin API, open that workspace's Data retention page in the Claude Console. Pick a card that isn't **Enterprise Frontier Safeguards**, then save; the workspace leaves the beta Enterprise Frontier Safeguards (EFS) feature once it no longer sends Sealed Safety Data to your bucket. If Anthropic Human Review was off, expect it to be switched on again by default when the card you pick is **Anthropic managed**.